Slides for a quarterly engineering review at a meal-kit delivery company listed upgrade targets as "Haiku 5.6, Opus 5.5, Fable 5.6." The engineer who wrote them from memory suspected the numbers were scrambled and wanted them right before presenting.

They were all wrong, and the titles on the Claude Platform "Migration guides" page supply the corrections. Those guides cover moving to the latest Claude models from previous Claude versions, and they target three version numbers across five models. Claude Haiku is the one at 5.5. Claude Opus and Claude Sonnet are both at 5.6. Claude Fable and Claude Mythos are both at 5.2. His corrected slide reads "Claude Haiku 5.5, Claude Opus 5.6, Claude Fable 5.2." Since the families don't share a single number, each name has to be written with its own version.